Marisol, a backend developer at a freight company, is connecting Claude Code to her team's Microsoft Foundry deployment. A colleague sent her the endpoint `https://my-resource.services.ai.azure.com/anthropic`, and she can't tell how much of that address belongs in her shell profile.

The variable she is filling in, `ANTHROPIC_FOUNDRY_RESOURCE`, takes only the bare Foundry resource name. For her endpoint, that name is `my-resource`:

```bash
export ANTHROPIC_FOUNDRY_RESOURCE=my-resource
```

Claude Code checks the shape of the value. It must be 2 to 64 characters long, use only letters, digits and hyphens, and neither begin nor end with a hyphen. The full endpoint URL fails that check, and so does the host name `my-resource.services.ai.azure.com`. If Marisol prefers to supply the whole URL, the variable for that is `ANTHROPIC_FOUNDRY_BASE_URL`, used in place of `ANTHROPIC_FOUNDRY_RESOURCE`.